**Q: The machine running our Claude Code self-hosted runner only has an SSH key for GitHub. Since repository URLs arrive as HTTPS, I assume we can't clone with it?**

You can. The runner flag `--git-ssh-rewrite <host>` covers two situations: a git host that only accepts SSH, and a runner host that has only an SSH key. For github.com, add this to the runner command:

```
--git-ssh-rewrite github.com
```

Before cloning, the runner then rewrites `https://github.com/owner/repo` to `git@github.com:owner/repo`. The flag is repeatable, so you can list more than one host.

One condition applies: SSH must connect without a prompt. Claude Code self-hosted environments, where these runners execute cloud sessions inside your network, are in public beta on Team and Enterprise plans.